**How Ask Claude to continue works in Resumable Messages**

Ask Claude to continue is the choice that carries an unfinished turn forward with a new message when there is no usable resumption token. In Resumable Messages, a Claude Platform beta, the developer prepares the turn first and then sends a `user` message that follows the complete blocks. On the supported models, such as `claude-opus-5-6`, the incomplete block isn't seen by Claude by default. To make its text visible, copy it into a `text` block placed last in the `assistant` message.